A desktop client designer has drafted a Model Context Protocol (MCP) proposal in which every rule concerns how a client displays things on screen. She worries that she must build an empty test just to satisfy the process.

She does not. SEP-2484 (created 2026-03-27, status Final) normally requires a conformance scenario, meaning a set of executable checks, before a Standards Track SEP that changes observable protocol behavior can become `Final`. A SEP whose normative requirements are all not protocol-observable, because they govern client rendering, implementation internals or similar, is exempt and needs no scenario at all. The condition is that all requirements are of this kind. A framework gap, where behavior is observable but the conformance framework cannot express it yet, is a different exclusion and does not count toward this exemption. Her sponsor confirms that the exemption is documented in the SEP.